**Q: I have a huge pile of old Claude Code sessions, and I remember scrolling forever to find the one I wanted to resume. Was that ever improved?**

Yes, in October 2025. Claude Code 2.0.27 (October 24, 2025) added two navigation aids to the session resume screen: filtering by the current branch, and search. Branch filtering narrows the list to sessions for the branch you are on, while search helps you locate a specific session. The same release introduced a new UI for permission prompts. The resume screen improved again in 2.0.64 (December 10, 2025), when `/resume` gained grouped forked sessions and keyboard shortcuts for preview (P) and rename (R).